**Comparison: The Agents and Hooks of the Honeycomb Plugin**

Honeycomb's plugin in the Claude plugin marketplace on claude.com is built to complement the Honeycomb MCP server. It supplies skills, agents and workflows for Honeycomb observability, spanning Beeline migration, OpenTelemetry instrumentation, SLOs, production investigations and query patterns. Two pairs of its components are easy to confuse, and each pair is compared below.

**The two agents**

| | honeycomb-investigator | instrumentation-advisor |
|---|---|---|
| User's need | Investigating a production issue | Improving an application's observability |
| Way of working | Autonomous, multi-step investigation | Autonomous scan of the codebase |
| Role of Honeycomb | The investigation is done using Honeycomb | The code is analyzed against what Honeycomb actually receives |

Both agents act autonomously, and both involve Honeycomb. They differ in the question being asked. A user with a production issue to investigate turns to honeycomb-investigator. A user who wants to know how the application's code compares with the data arriving in Honeycomb turns to instrumentation-advisor.

**The two hooks**

A hook runs at a set moment around a tool call. The plugin includes one hook for each side of that call.

| Hook | When it runs |
|---|---|
| PreToolUse | Before a tool call |
| PostToolUse | After a tool call |

The agents are told apart by the user's goal, whereas the hooks are told apart by timing: PreToolUse precedes the tool call and PostToolUse follows it.